**The Chat SDK sample for Managed Agents runs in a browser, but my team lives in Slack. I take it I need to write a new handler?**

No, the handler carries over. In the Chat SDK quickstart for Claude Managed Agents (beta), you swap the adapter in Vercel's Chat SDK, and the same handler moves from the browser chat to Slack. Teams, Discord and WhatsApp are reachable in the same way, by changing the adapter.

The sample is a research analyst in which each conversation is one persistent session, with the agent loop running server-side. It is in the `anthropics/claude-quickstarts` GitHub repository under `managed-agents/chat-sdk`.